For Azure-hosted Claude deployments, support for continuing a stopped turn is limited to the Opus, Sonnet and Haiku families. A developer on Microsoft Foundry (hosted on Azure) can pick Claude Haiku 5.5, Claude Sonnet 5, 5.5 or 5.6, or Claude Opus 4.8, 5 or 5.5. Picking Claude Opus 5.6, or any Fable or Mythos model, falls outside the supported list there. This support is for Resumable Messages, the Messages API beta that lets one assistant turn span several requests through a resumption token.